A newcomer unsure what to ask Claude about government data has five suggested starting points. One concerns how large the national debt is and how quickly it grows. Another compares unemployment in the user's state with the national rate. A third asks whether rent, groceries or something else is driving inflation. The last two cover where federal spending goes, including which agencies spend the most, and how the population of the user's state is changing. All five appear on the Claude marketplace page for the USAFacts Government Data Connector.